**Finding the right model-training policy for an account**

Working out how Anthropic uses personal data in model training starts with the kind of product an account is on, because Anthropic's Privacy Center answers the question in two places. One article covers commercial products, with Claude for Work and the Anthropic API as examples. Another covers consumer products. A developer running Claude Code from a Pro account belongs in the second group, since the consumer article covers Claude Free, Pro and Max along with Claude Code use from accounts on those plans.